When an advisor using Anthropic's Claude for Financial Advisors plugin asks to review a household's alternative investment positions ahead of a meeting, no exact command is needed. Wording such as "how's [client] doing on their alts", "what's going on with [client]'s PE/private investments", "prep the [client]'s alts review" or just "alts brief" is enough, and typing "/alts-brief" works too. All of these are listed triggers for the skill named alts-brief, which prepares the alternative-investments brief.